# Timeline: the life of one Claude Tag Bundle Domain

The Bundle Domains endpoints belong to the beta organization part of the Claude API and manage which hosts a Claude Tag Bundle allows or blocks. They offer List, Create, Get, Update and Delete under `/v1/organizations/claude_tag/bundles/{bundle_id}/domains`. The sequence below follows one hypothetical Bundle Domain from its first request to its removal.

**First, creation.** A script sends Create Bundle Domain, and the call times out, leaving the script unsure whether the record exists.

**Next, the retry.** Create Bundle Domain can be sent again after a timeout or a 5xx error, so the script repeats it. The response is 409, which is what the API returns if the Bundle Domain was stored.

**Then, the review.** The team lists the Bundle's allowed and blocked hosts:

```
GET /v1/organizations/claude_tag/bundles/{bundle_id}/domains
```

List Bundle Domains sorts by `created_at`, newest first, so the recent record appears ahead of older ones.

**Finally, deletion.** When the rule is no longer wanted, the team removes it with Delete Bundle Domain:

```
DELETE /v1/organizations/claude_tag/bundles/{bundle_id}/domains/{domain_id}
```

From that point, the requests that the Bundle Domain allowed or blocked are decided by whatever else covers them.